**Q: Is there a launch-your-agent example where the agent's output is a file that gets scored, like a finance spreadsheet?**

Yes, the "Document-producing analyst" archetype covers that case. In the examples bank of Anthropic's launch-your-agent skill, it is a research or finance task whose deliverable is a graded artifact. The example given is a DCF (discounted cash flow) model in .xlsx, judged against a rubric.

This archetype is drawn from the DCF example that runs through two Claude Managed Agents docs pages: Outcomes, the grade-and-revise loop, where it appears as a rubric-graded spreadsheet deliverable, and Skills, where it uses the `xlsx` skill. The bank's suggested next directions are file-based rubrics, pptx and docx variants of the deliverable, and a recurring refresh on a deployment.